A reply from Claude, a model picker that shows the user's models, and the agency's banner on screen are the signs that a managed Claude Desktop device works with Claude for Government. The banner is expected only if one was set on the portal's Config page. An administrator looks for these signs by signing in on the device as a test user and sending a message. That test account must have a seat tier.